**Where cache breakpoints land in a computer use loop**

*Experienced with prompt caching, new to `computer_toolset_20260801`. Can I set `cache_control` per action inside `configs`? And if I mark the second result in a multi-action turn, does the breakpoint sit right there?*

No to both. For the tool definition, `cache_control` belongs on the toolset entry only, where it sets a breakpoint at the toolset definition:

```json
{
  "type": "computer_toolset_20260801",
  "cache_control": { "type": "ephemeral" }
}
```

In the conversation itself, Claude's computer use calls often come several to a turn, which is called a batch action. A breakpoint on any `tool_use` or `tool_result` block within such a batch takes effect at the end of that batch. Marking the second result therefore applies the breakpoint where the whole batch finishes.